**Which steps apply when a Claude API turn stops**

A developer who already handles a stop such as `pause_turn` by following the server tools documentation needs different steps when the request carries a `resumption` parameter. That parameter belongs to Resumable Messages, the beta Claude API feature for pausing a turn and continuing it with a token, and its rules take precedence over another feature's steps for the same stop. In the Claude SDK, `resumption` is passed through the beta Messages methods. The beta header for the feature is `resumption-2026-10-08`.